**Q: I'm a bench biologist and have barely touched any AI tool. I assume Claude Academy's AI Fluency for Scientists course is really meant for computational people who already code with AI?**

No, that assumption is mistaken. AI Fluency for Scientists, a beta course on Claude Academy, is written for working scientists in the life sciences, and it names three kinds: bench, computational and clinical. A bench biologist is squarely in its audience. It also requires no AI experience, so having barely used an AI tool is not a barrier. Its opening part, "Lay the groundwork," starts before you give an AI any work, by having you plan how you will collaborate with it and what you will share.